**Q: We use Claude for Outlook through our internal LLM gateway. I assumed we could still add Anthropic's Microsoft 365 connector. Can we?**

No. The Microsoft 365 connector hosted by Anthropic isn't supported when Claude for Outlook connects through a third-party platform, and an LLM gateway counts as one, along with Amazon Bedrock, Vertex AI, and Microsoft Foundry.

That connector is separate from the add-in's own mailbox access. The add-in itself reads the open email or event through Office.js and uses Microsoft Graph for things like thread retrieval, search, and free/busy lookups. It never sends mail or invites, so drafts wait unsent in Outlook until you click Send.